**Set-level diversity metric**

A set-level diversity metric looks across the outputs of an eval as a group rather than at one case. In an eval of a Claude app, it, or a programmatic diversity metric, is paired with a per-case pairwise judge when cross-case mode collapse is a risk, meaning every output converges to one style. The pairing is needed because the judge structurally cannot see that collapse: each converging output can still score "better than baseline" in its own comparison.